At a design agency, the technical lead wants staff to keep opening outside sites in the Claude Code desktop app's Browser pane for reference, while Claude itself stays off those pages. Her first draft of the policy blocked external browsing for everyone, and the designers complained.

She had chosen `disableBrowserExternalNavigation`, which shuts off external browsing for people and Claude alike. The narrower key is `browserExternalPageTools`: people can still open external sites themselves, but Claude can't use its tools to read or act on them. She removes the first key and puts this in `managed-settings.json`:

```json
{
  "browserExternalPageTools": "disabled"
}
```

Local dev server previews in the Code tab keep working with Claude's tools. In the desktop app's Cowork and chat, however, Claude can't use its tools on built-in browser pages, localhost included. Both keys are managed-only, and the terminal CLI ignores them.